"When will it be back?" is the message filling the inbox of a tax-season bookkeeping helper. Its organization spent everything that its plan allows on the Claude API by mid-March, every request now returns HTTP 429, and the owner must put a time on the status page.

What the organization reached is its spend cap, the monthly maximum attached to its usage tier. API usage stays paused until 00:00 UTC on the first day of the next month, here April 1 at 00:00 UTC. The reset follows UTC, so the owner converts that moment to her customers' local time; the error message also states when access returns.

If two weeks offline is too long, she can request a higher limit, because moving to a higher tier restores access. Retrying in the meantime, including the SDK's automatic retries, keeps failing.